A single Claude API agent refactoring a large codebase over several sessions can have three needs at once. Old tool results pile up and should be pruned, which is the job of context editing. The conversation still approaches the context window limit and should be summarized, which compaction does. Progress has to be available in the next session, which memory provides. Running the three patterns side by side is common among long-running agents.